# Code review: credentials in an Anthropic Terraform provider configuration

A pull request for a configuration on the Claude API proposed pasting an organization admin token into the Anthropic provider block and also exporting it permanently on the team's shared CI runner. The review asked for changes to both.

**Take the token out of the provider block.** Keys and tokens never belong there, since Terraform plan files contain whatever is written in the block. If the goal is to tie the configuration to one identity, name a profile:

```hcl
provider "anthropic" {
  alias           = "admin"
  organization_id = var.organization_id
  profile         = "admin"
}
```

With `profile` set, this block uses only that profile and ignores any other credential the environment holds.

**Remove the long-lived admin credential from the shared runner.** The environment is readable by provisioners, external data sources and other providers in the same configuration, so a standing organization admin credential there is exposed to all of them.

**Use a supported route to organization access.** There are two. For a run at a terminal, an organization admin signs in with `ant auth login --profile admin --scope org:admin`, which makes `admin` active until `ant profile activate default` switches back. For automation, a Workload Identity Federation profile can manage organization resources when two conditions hold: its federation rule grants the `org:admin` scope, and the rule targets a service account whose `organization_role` is `admin`. An account left at the default role, `developer`, does not qualify. That `org:admin` rule is created in the Claude Console.